Amara writes internal documentation for a music lessons startup. She has the names of the four stages that a meeting passes through in the company's iPhone app, but she needs one line on what each stage is responsible for.

The reference flow in the iOS Meeting SDK architecture guide of the Zoom plugin, a partner-built Claude plugin in Anthropic's knowledge-work-plugins repository, pairs every stage with a concern:

- The iOS UI goes with user intents.
- The Meeting Coordinator goes with a local state store.
- The Backend Sign Service goes with role/token policy.
- The Meeting SDK goes with SDK delegates/events.

These pairings give Amara her four lines, in the order the flow runs. They also tell her readers where to look. A question about roles or tokens points to the Backend Sign Service, and a question about stored meeting state points to the Meeting Coordinator.